**The eval for our Claude API ticket router has a flaw that makes scores noisier and limits how widely they apply, yet the same prompt wins regardless. I planned to headline it because it took me longest to find. Good idea?**

Move it down. Severity in an eval audit report depends on what a problem does to the conclusions. A flaw that adds noise or limits generality, without flipping any conclusion, ranks below one that makes the numbers actively misleading, such as infrastructure errors scored as failures, and it appears later in the report.

Check one thing before demoting it. If the noise floor (the half-width of the paired-difference 95% confidence interval) is larger than the effect your team is looking for, that is itself a top-severity finding.